**How to add a method to a Claude Tag domain entry (Python)**

A Claude Tag Bundle holds domain entries, each of which allows or blocks Claude's network requests to the hosts that it names. The Claude Tag API, which manages them, is in beta and is available to Claude Enterprise organizations only. An allow entry created with the defaults permits `GET`, `HEAD`, and `OPTIONS` on port 443. These steps add `POST` to such an entry.

1. Use an Enterprise Admin API key with the `write:claude_tag` scope in `ANTHROPIC_API_KEY`.
2. Write out the complete list of methods that you want. An update replaces each stored list with the list that you send, so the three defaults have to appear next to `POST`.
3. Omit whatever should stay the same. The call below sends no `hosts`, so the entry goes on matching the hosts that it already had.

```python
client = anthropic.Anthropic()

domain = client.beta.organization.claude_tag.bundles.domains.update(
    "apr_01Tk7mWb4XcQ9dF2yLs8Vn3e",
    bundle_id="capp_011CZkZjLP1cWxj5EtMmdgbq",
    match={"methods": ["GET", "HEAD", "OPTIONS", "POST"]},
)

print(domain.match.methods)
```

4. Check the printed value of `domain.match.methods` to confirm that all four methods are stored. The ID is still `apr_01Tk7mWb4XcQ9dF2yLs8Vn3e`, because an update modifies the entry in place.

Expect the new rule to apply within about a minute. It reaches Slack threads that are already open as well as ones that start later, so work that Claude has in progress is affected.

This short request is enough for changing which requests the entry matches. Turning an allow entry into a block entry, or the reverse, requires more fields.